**From 60 seconds to 10 minutes in Claude Code 2.1.3**

Ten minutes replaced 60 seconds as a time limit in Claude Code on January 9, 2026, when version 2.1.3 shipped. The new value was ten times the old one and gave slow-running hooks on tools more room to finish. The limit that moved from 60 seconds to 10 minutes was the tool hook execution timeout.